The survey in the 2026 State of AI Agents Report found that more than half of businesses already used AI agents for complex, multi-step workflows such as customer service resolution and employee onboarding. According to the report, these workflows often involve sensitive customer data, proprietary business logic and access to internal systems, which makes trusted, secure AI technology essential for production deployment.